**One bad value in my Claude Tag setup request got rejected. Were the good values saved? Does the channel even exist?**

None of the values were saved. When the Claude Tag API (beta, Claude Enterprise only) refuses any value in a request's `settings` object, it stores no setting from that request. Send valid `instructions` together with an archived environment in `environment_id`, for instance, and the instructions aren't stored either.

The setup itself is a different matter: a channel that the request set up stays set up. Fix the refused value, then send all the settings you intended with Update Slack Channel, including the ones that were valid the first time.